Mei is building a transcript viewer with "next" and "previous" buttons. Her first attempt pulls apart the position markers that come back with each batch of messages and tries to calculate the next one herself.

The Get chat messages endpoint of the Claude Compliance API, `GET /v1/compliance/apps/chats/{claude_chat_id}/messages`, already supplies what she needs: pagination cursors, which are strings marking a place in the results. For the next page, she passes the `last_id` value from the most recent response as `after_id`. For the previous page, she passes that response's `first_id` as `before_id`.

```
GET /v1/compliance/apps/chats/claude_chat_abc123/messages?limit=50&after_id=<last_id>
GET /v1/compliance/apps/chats/claude_chat_abc123/messages?limit=50&before_id=<first_id>
```

Her parsing code should be removed. The cursors are opaque strings that clients should not parse or interpret, because their format may change without notice.